A string-literal union cannot carry a deprecation tag on individual members, and a feature with no schema types has nowhere to put one. Those limits shaped how SEP-2596 (created 2026-04-17) marked two Deprecated Model Context Protocol (MCP) features. HTTP+SSE is absent from `schema.ts` and is flagged in the transport prose alone. For `sampling/createMessage`, just `"thisServer"` and `"allServers"` are deprecated and `"none"` remains the recommended value, yet the `@deprecated` tag covers the entire `includeContext` property.